**With ZDR-eligible web fetch, nobody keeps the URLs Claude requests, right?**

I'm using `web_fetch_20250910` on the Claude API, which is eligible for Zero Data Retention. My understanding is that the query parameters in fetched URLs can't be stored anywhere.

**Answer:** That understanding misses one party: the website itself. Even when web fetch runs in a configuration eligible for Zero Data Retention (ZDR), the publisher of a site might retain any parameters passed in the URL when Claude fetches content from it. If Claude fetches `https://example.com/article?ref=abc`, the operator of `example.com` might keep that `ref` value. The caveat applies to any ZDR-eligible web fetch setup, including a `_20260209` or later version set to `"allowed_callers": ["direct"]`.